A team running both data visualization jobs and web development jobs on Claude Managed Agents may want different packages in each kind of container. The way to get that is to keep a separate reusable template for each use case, and this template is called an environment. Containers started from it run in Anthropic's infrastructure, where scaling, the lifecycle of containers, and the orchestration of work are Anthropic's job rather than the team's.